**Copying from the screen gives the wrong value**

Deepak builds a crop-forecasting dashboard on Google Cloud. A refresh of his linked project in Anthropic's Verification Portal came back with "Couldn't verify access", so he has to grant access a second time. To avoid typos, he plans to copy the project's number from the list in front of him and paste it into the form.

That number is the wrong input. The **Linked accounts** page lists a number for a Google Cloud project, but the form that opens from **Link account** needs the project ID. Deepak should type the ID of the same project that is already linked.

After that, he runs the setup that the portal displays, clicks **I've granted access**, and finishes with **Verify**. His project remains linked from start to finish.